`mcp.configured_count` is an attribute on `agent.query`, the per-turn root span that the Claude for M365 add-in sends to a custom OpenTelemetry collector. It counts the MCP (Model Context Protocol) servers that were connected or failed when the add-in finished loading the connectors of the user's Claude account, including servers from your deployment's configuration. `mcp.connected_count` gives those that were connected, and `mcp.failed_count` gives those that had failed to connect. The counts read 0 on a third-party platform connection, including one managed from the Enterprise Admin Console.